# Worked example: one typed skill through a Claude Code `UserPromptExpansion` hook

A developer types `/my-plugin:example-skill arg1 arg2` in Claude Code. Before the expanded prompt goes to Claude, the `UserPromptExpansion` event fires. Claude Code tests each hook's matcher against `command_name`, and a hook with an empty matcher fires for every prompt-type command.

**Input.** The hook receives the common fields plus five specific to this event:

```json
{
  "session_id": "abc123",
  "transcript_path": "/Users/.../00893aaf.jsonl",
  "cwd": "/Users/...",
  "permission_mode": "default",
  "hook_event_name": "UserPromptExpansion",
  "expansion_type": "slash_command",
  "command_name": "my-plugin:example-skill",
  "command_args": "arg1 arg2",
  "command_source": "plugin",
  "prompt": "/my-plugin:example-skill arg1 arg2"
}
```

The typed line has been split: the name, with its plugin prefix and without the slash, is in `command_name`, and the arguments are in `command_args`. The `prompt` string holds the whole line. Skills and custom commands report `slash_command` as their `expansion_type`, while a prompt from an MCP server reports `mcp_prompt`.

**Output.** Suppose the hook refuses the command. It prints:

```json
{
  "decision": "block",
  "reason": "This slash command is not available",
  "hookSpecificOutput": {
    "hookEventName": "UserPromptExpansion",
    "additionalContext": "Additional context for this expansion"
  }
}
```

Placement matters here: `decision` and `reason` sit at the top level, and `additionalContext` is nested in `hookSpecificOutput`.

**Variations.** A hook matching `deploy` can look for an approval file and block `/deploy` when the file is missing. A hook matching a review skill can omit `decision` and put the team's review checklist in `additionalContext`.